**Comparing `s3_mount` and `sandbox_path` on a Bedrock agent**

Folders of skills available to a Managed Agents agent on Amazon Bedrock appear in the `skills` list of the `anthropic_beta_bedrock_agent` data source, part of the Anthropic Terraform provider (public beta). The list describes a folder through two read-only nested attributes, `s3_mount` and `sandbox_path`, which differ in how much they record.

| Attribute | Field | Type | Meaning |
|---|---|---|---|
| `s3_mount` | `mount_path` | String | Where the folder is mounted in the sandbox |
| `s3_mount` | `region` | String | AWS Region of the bucket |
| `s3_mount` | `s3_uri` | String | The S3 folder |
| `sandbox_path` | `path` | String | Absolute path of the folder |

The `s3_mount` attribute carries three fields. Two of them, `s3_uri` and `region`, locate the folder in S3, and the third, `mount_path`, gives the place in the sandbox where that folder is mounted. By contrast, `sandbox_path` has only the `path` field, so it names no bucket and no Region.

Two rules govern the value of `s3_uri`. It ends in exactly one trailing `/`, which matters when the value is compared with another string or joined to one. If the URI contains `{session_id}`, the data source returns that text as written, so the output shows the literal `{session_id}` and not a particular session's identifier.